The personalization rule in the examples bank of Anthropic's launch-your-agent skill limits how Claude adapts an archetype, or starter agent pattern, for a founder building on Claude Managed Agents. Only three things may change: the name/company/product slots, one sentence of domain context, and the output format. The underlying config shape is not rewritten; it comes from the cookbook or doc that the archetype traces to.